Different security needs lead to different ways of authenticating to Claude in Amazon Bedrock. For the most secure long-lived access, use the recommended Bedrock service role. For sign-in through a corporate identity provider with sessions of at most 12 hours, use IAM assumed roles. For software that is unable to sign requests, use bearer tokens, which rank last in preference. These three are the supported paths.